**The three tool call event types on a session stream**

`agent.custom_tool_use`, `agent.tool_use` and `agent.mcp_tool_use` make up the set of events that Claude Managed Agents (beta) emits when the agent calls a tool. Any of them can begin a pause. A session can pause because the agent called a custom tool, which your own system has to run, or because a permission policy requires you to confirm the call. Both cases follow one sequence: the call is emitted, you answer it according to its `evaluated_permission` value, and the session continues after all blocking calls have been resolved.